A subtitle-localization service ran `claude-haiku-4-5` as its main model, with `claude-sonnet-4-6` supplying planning guidance on tone and running jokes. The developer moved the main model to `claude-haiku-5-5`, changed nothing else, and every request began returning `400 invalid_request_error`.

The service uses the Claude API advisor tool (beta), where the request's top-level `model` is the executor and the `model` inside the tool definition is the advisor. The advisor must be at least as capable as the executor, and an invalid pairing is rejected with that 400. `claude-sonnet-4-6` is a valid advisor for `claude-haiku-4-5` but not for `claude-haiku-5-5`. Naming a valid advisor fixes it:

```json
{
  "type": "advisor_20260301",
  "name": "advisor",
  "model": "claude-opus-5-5"
}
```

The same error appears when the advisor requires data retention, as Claude Opus 5.6 does, and the organization doesn't meet that requirement.